"No transactions in this window" is the placeholder row that keeps an empty forecast window visible, so that all three windows always appear. Windows with activity show their transactions in date order, with a running net (cumulative inflows minus outflows within that window) and a closing subtotal row for total inflows, total outflows and net. Transactions already in the past sit apart at the bottom, greyed out for reference. Together these rules define the Detail sheet of the XLSX workbook from the cash-flow-snapshot skill in Anthropic's small-business plugin.